**Fetching a single Claude Tag Bundle credential in Python: which ID goes where?**

The credential's `apc_` ID is the positional argument, and the Bundle's `capp_` ID goes in the `bundle_id` keyword. Call `retrieve` in the Claude Tag API, which is in beta and open to Claude Enterprise organizations only:

```python
import anthropic

client = anthropic.Anthropic()

credential = client.beta.organization.claude_tag.bundles.credentials.retrieve(
    "apc_01SvpyRQK3nN6eH9uhRA7n1q",
    bundle_id="capp_011CZkZjLP1cWxj5EtMmdgbq",
)

print(credential.display_name)
```

This differs from `create` and `list`, which take the Bundle ID as their positional argument. The result describes the credential that Claude uses for an outside service but does not contain its secret. Reading needs an Enterprise Admin API key with `read:claude_tag`.